**Q: Claude Opus 5.5 sometimes returns thinking blocks with no text. I assume those are junk, so my filter drops them before saving history. Fine?**

No, keep them. On Claude API models with preserved thinking, Claude Opus 5.5 among them, a thinking block with empty text is complete: the reasoning is stored, encrypted, in the block's `signature`. Every assistant turn should go back exactly as it arrived, meaning the entire `content` array of the response, with all blocks in their original order.

Your filter is one of the usual ways this goes wrong. Serializers and stream parsers can also break the exact round trip, so check those parts of your code too. One special case exists: a turn containing a `fallback` block is governed by a separate rule of its own.